# Briefing for a New On-Call Engineer: Reading an Installed Weather Report

This briefing is for someone joining a channel where the On-Call Kit's weather report is already installed. The kit, from the GitHub repository anthropics/oncall-kit, defines this routine in `templates/routines.md`. A routine is a standing instruction pasted into the channel, and this one has Claude run the kit's weather skill on a schedule.

**A silent channel can be normal.** The routine instructs Claude to post only when one of the weather skill's gates fires. The report itself, a canvas or a repo file depending on the team's setup, is to be refreshed on each full cycle regardless of whether a gate fired, so that is the place to look between posts.

**Check what is installed.** The routine registry canvas shows at a glance which routines the channel has. A drift check in the weekly handoff confirms that this registry still agrees with the routines actually installed. Asking "what routines are set up here?" in the channel answers the same question.

**Changes are open to everyone in the channel.** Any member can ask for that list, describe an edit, or ask Claude to disable a routine by name. The kit intends this access.

**One edit needs care.** The weather skill has a cadence guard that works toward target gaps, one for when a page-severity incident is open and one for quiet periods. The routine's schedule interval is meant to be the tightest cadence the team will ever want. If an edit makes the schedule slower than the fastest target gap, a page-severity incident cannot get its tight cadence, and the kit says never to set it that way.